# `transport` and `source` in `managedMcpServers` entries

`transport` is a field of `managedMcpServers` entries, which define managed MCP (Model Context Protocol) servers in Claude Desktop. Release v1.40609.0 (2026-08-27) asked administrators to remove `transport: "builtin"` and `source`, and to add `transport: "http"`, `"sse"` or `"stdio"` to any entry without one that is not a built-in server. A built-in Microsoft 365 or GitHub entry takes no `transport`. After October 7, 2026, 12:00 PM Pacific Time, a non-conforming entry is rejected until rewritten. `source` is ignored by the desktop but refused by a customer-run Apps Gateway. A fragment of a non-built-in entry:

```json
{ "transport": "http" }
```